`denyRead` and `allowRead` are the two settings that govern filesystem reads in Anthropic Sandbox Runtime (srt), and they follow a deny-then-allow model. Reading is allowed everywhere by default, so an empty `denyRead: []` leaves full read access. Broad regions can be denied and specific paths inside them re-allowed, because `allowRead` takes precedence over `denyRead`. The first line below blocks access to SSH keys; the second blocks all of `/Users` except the workspace.

```
denyRead: ["~/.ssh"]
denyRead: ["/Users"], allowRead: ["."]
```